**Who emits what: three authors of one Claude Managed Agents trace**

With both SDK tracing and API tracing set up, an OpenTelemetry trace of a Managed Agents chat request holds spans written by three parties. The example here is a request in which the agent uses `bash` and the custom tool `list_issues`.

| Author | Spans |
| --- | --- |
| Your code | Root `POST /chat` (SERVER); `list_issues` inside the SDK tool span |
| Anthropic SDK | Four `CLIENT` spans (stream, list, two sends); `anthropic.custom_tool_use list_issues` |
| Claude API | A `SERVER` span per request; `anthropic.session.turn` spans and their contents |

The SDK and API layers are chained. A client span such as `anthropic.sessions.events.send` has an identically named server span as its child, and a turn started by that request hangs under the server span. The turn may end later than its parent.

Each Sessions API request and each agent turn has its own span. A turn holds spans for its model requests, its outcome evaluations and the tools that the API runs, apart from the exceptions that the tool span reference lists.

A tool span's name reveals who ran the tool. `anthropic.tool_use bash`, with `gen_ai.tool.name = bash`, sits within the turn because the API ran it. `anthropic.custom_tool_use list_issues` follows the turn because the SDK's session tool runner ran it, and without SDK tracing it is not emitted.

The example has three turns: one that stops with `requires_action`, one on another thread nested in the first, and one that opens with the tool result. Managed Agents tracing covers all models on the Claude API, Claude Platform on AWS and Claude Models on Google Cloud (Anthropic managed).